Setting `autoModeEnabled` to `false` doesn't stop Claude Desktop from having shell commands and newly started sub-agents checked by the inference provider, and no other Claude Desktop setting stops it either. From version 19.39161.1 on, with Claude Models on Google Cloud (Anthropic managed) as the provider, the app requests this check for Claude tab sessions that run in **Manual** mode. Scheduled task runs count, as do chats with advanced file analysis switched on. The behavior is the review of shell commands in Manual mode.